For four months Aisha has reviewed pull requests and written documentation for a Model Context Protocol (MCP) working group. She wants her presence to count toward the minimum turnout when the group votes.

The status she is after is WG Member, the tier counted for quorum in a working group. It requires three things. The first is sustained participation over 3 months, with contributions of code, specification text, reviews or documentation, and her reviews and documentation are qualifying kinds of work. The second is a nomination by an existing WG Member or Lead. The third is that the Leads, Core Maintainers and Lead Maintainers raise no objection within 7 days.

Her next step is to find a WG Member or Lead willing to nominate her. The same three requirements apply in an MCP interest group that has adopted the WG Member tier.